**Q: My understanding is that code I contribute under the Anthropic Terraform project's CLA carries no warranty from me. Correct?**

Yes, with two exceptions. Under section 6 of the Anthropic Terraform project's Individual Contributor License Agreement (CLA) v2.2, you provide your Contributions, the original work you intentionally submit to Anthropic, PBC, on an "AS IS" basis, without warranties or conditions of any kind, either express or implied. The disclaimer includes, without limitation, warranties or conditions of title, non-infringement, merchantability, or fitness for a particular purpose.

The exceptions come from the opening words of the clause: "Unless required by applicable law or agreed to in writing." A legal requirement or a written agreement can therefore change that default.